**Can my MCP host just check for `skill://` at the start of a URI to tell what's a skill?**

No. Under the Model Context Protocol (MCP) Skills extension (`io.modelcontextprotocol/skills`), hosts MUST NOT identify a resource as a skill solely by its URI scheme.

The `skill://` scheme is a recommendation for servers and not a requirement. Servers SHOULD use it, as in `skill://code-review/SKILL.md`, but they MAY use another scheme. A prefix check would therefore miss valid skills that a server publishes under a different scheme, and the prefix alone is not grounds for treating a resource as a skill. To discover skills, use `skills/list` once the server has declared the extension.